**Q: `iam.amazonaws.com` works fine through our Claude Tag AWS SigV4 connector, so I assumed any host without a region would. Why does `ec2.amazonaws.com` fail?**

Region-less hosts are an exception, not the general rule. Agent Proxy, the layer that signs Claude's AWS requests with your stored credential, handles hosts with no region only for S3 and for a fixed set of services. That set includes IAM, STS, Route 53, CloudFront, and Organizations, which is why `iam.amazonaws.com` and `sts.amazonaws.com` succeed.

For any other service, a hostname lacking a region can't be signed, and `ec2.amazonaws.com` is one such case: the request fails before it gets to AWS. The form `service.region.amazonaws.com` is one that Agent Proxy does sign.